**Adding, reading, updating and removing a Zoom Room in Zoom Phone**

Four basic operations on a Zoom Room in Zoom Phone each have their own OAuth scope in `granular-scopes.md`, a file of the Zoom plugin in Anthropic's knowledge-work-plugins repository. In order, "Add a Zoom Room to a Zoom Phone", "Get a Zoom Room under Zoom Phone license", "Update a Zoom Room under Zoom Phone license" and "Remove a Zoom Room from a ZP account" map to the lines below. No unsuffixed version is listed for any of them.

```
phone:write:room:admin    phone:write:room:master
phone:read:room:admin     phone:read:room:master
phone:update:room:admin   phone:update:room:master
phone:delete:room:admin   phone:delete:room:master
```